**Surely the Compliance API's file content endpoint always returns the same bytes the user uploaded? My code saves every PDF attachment with a `.pdf` extension.**

Don't count on that. For certain chat attachments, claude.ai stores extracted text, which happens with some Word, PowerPoint, and PDF uploads. In those cases Anthropic's Compliance API does not include the original file, and the file content endpoint gives you the extracted text instead.

A slide deck or PDF handled this way comes back as its text rather than as the document the user attached. This applies to some uploads in those formats, not necessarily every one, so your code should not assume that the response matches the upload's format.